**New to this: I can list our plugins with a Compliance Access Key. Which credential lets me delete one or edit a marketplace's settings?**

You need an Enterprise Admin API key that has the `write:plugins` scope. That is the credential for changes in the Plugins API, the part of Anthropic's Admin API that handles an organization's plugins and plugin marketplaces. Use it to create a plugin, change or delete one, alter a plugin's installation settings, or alter a marketplace's settings.

Your Compliance Access Key covers the reading side. With `read:compliance_org_data`, and while the Compliance API is on, it can list and retrieve plugins, versions and marketplaces, download version files, and list installation settings and shares. A cleanup script can find plugins with that key, but its delete step needs the `write:plugins` key.